**Ready-made help for specs, roadmaps and market analysis in Claude Cowork**

Product managers who want a head start on feature specs, roadmap planning, user research synthesis, stakeholder updates or competitor tracking do not have to build that structure themselves in Claude Cowork. Market-analysis skills set up in advance for building a comparison matrix and scoring gaps, `/competitive-brief` among them, are bundled in one plugin named Product Management. Its availability can depend on the admin in organizations where an admin manages plugins.